**A signed commit with no co-author line**

Dmitri wrote a script that commits a summary file after every Claude session ends on his company's servers. He notices that these commits are signed like Claude's own, yet they lack the line crediting the colleague who started the session, and he suspects a bug.

This is expected behavior. His script is a `post-session` lifecycle hook on a Claude Code self-hosted runner, the process that runs cloud sessions in your network (public beta on Team and Enterprise plans). On a runner on v2.1.280 or later that was started with `--configure-git`, commits made from a `checkout` or `post-session` lifecycle hook are signed as the session too. They do not get the `Co-authored-by:` trailer, which the runner's git hooks otherwise add for the session's creator.